A marina's berth-booking agent needs one of its tools singled out for special settings. The developer knows the tool as `find_slip`, its name in her own code, and wants to know what name the agent's configuration should use.

Her agent runs on Claude Managed Agents, which is in beta on Amazon Bedrock. There, MCP tools reach agents through an Amazon Bedrock AgentCore Gateway, and the gateway sets the names. It joins the target, meaning the thing placed behind the gateway, to the tool with three underscores:

```
<target>___<tool>
```

A `search_tickets` tool on a target named `tickets` becomes `tickets___search_tickets`. With a target called `berths`, her tool is `berths___find_slip`. She should copy the exact name from the gateway's tool list, because an entry in the MCP toolset's `configs` (C#, Go: `Configs`) applies only when the name matches exactly.